`phone:write` and `phone:write:admin` overlap in the classic scopes reference of the Zoom plugin for Claude (anthropics/knowledge-work-plugins). Many user-level Zoom Phone APIs appear in the lists of both Zoom classic OAuth scopes. Examples include "Send fax", "Unassign a phone number", "Update a user's profile", "Assign calling plan to a user", "Delete a voicemail", "Delete a call recording" and "Add an extension's inbound block rule".